At closing time a food-truck ordering bot tells Claude that the kitchen has stopped taking hot orders. Earlier chats run normally, but each request carrying that notice comes back with status 400 and this text:

```
role 'system' is not supported on this model
```

The Claude API returns this error when a request has a system-role entry in `messages` and the model named in the request lacks support for mid-conversation system messages. That feature lets an application add an operator instruction partway through a chat, as the bot does with `{"role": "system", "content": "Kitchen closed - drinks only."}`, and it is gated by model.

Hunting for a missing beta header will not help, since the feature needs none. To keep the entry in `messages`, the developer sets `model` to one that supports the feature. The top-level `system` parameter is the other place for operator instructions.